The organization extra usage limit can stop Claude Tag, the Claude app in Slack, in either a DM or a channel. It is a different cap from a Claude Tag spend limit, which an admin sets for the organization or for a channel. When the organization's extra usage limit is the one reached, Claude posts a message that begins "Your organization has reached its extra usage spend limit, so I couldn't finish this turn."